**How to start a career plan with Claude**

Claude can compare a resume with the jobs a person wants and lay out skill gaps, timelines, people to contact and specific next steps. Setup takes four steps.

1. **Give Claude your resume.** If it is stored in Google Drive, toggle on the Google Drive integration. Claude then reads the file straight from Drive, and you don't have to upload it as a PDF.

2. **Check web access.** Claude needs Web Search enabled to look up current information. The new Claude experience has no web search toggle; there, Claude searches the web when doing so helps.

3. **State your goals and link the postings.** Say where you are now and which roles you are aiming for, with a link to each job posting.

4. **Ask for both documents in one prompt.** For example:

> I'm a sophomore at UC Berkeley targeting these roles: Associate Product Manager at a music streaming company (https://musicstreaming.example/careers/apm) and UX Researcher at a travel platform (https://travelplatform.example/careers/researcher). After analyzing my resume against these roles, build an Action Tracker showing what to do next and a Skills Portfolio Log showing what I've done.

In Claude Academy's version of this exercise, a single request of this kind returns two files. The Career Action Tracker is a DOCX document that looks forward and tells you what to build next. The Skills Portfolio Log is an XLSX workbook that looks back, recording finished work so that you can mine it for resume bullets and cover letters.